Diff Review and Code Map are among the six built-in templates of the Playground plugin, which is listed in the Claude marketplace and generates interactive single-file HTML explorers. Diff Review is for reviewing code line by line. Code Map is for visualizing the relationships within a codebase and the way data flows through it.